A vice president of engineering oversees a dozen teams and wants AI to be part of how they plan, write and ship software. The change is large, and he cannot tell where to begin or whether to involve everyone at once.

Anthropic's piece "The path to an AI-native SDLC: where and how to start" is written for that starting point. SDLC stands for software development life cycle. The piece covers the prerequisites and gives three steps for getting started. The first is to agree on targets. The second is to find your biggest bottleneck. The third is to fix it with one team. For the vice president, the steps answer both of his doubts: the place to begin is the biggest bottleneck, identified after targets are agreed, and the first fix involves a single team out of his twelve.